Evidence of which addresses TRES Finance monitors, needed when preparing for an audit, comes from the Organization Wallets report, API type `INTERNAL_ACCOUNTS`. The tres-report-advisor skill in the TRES Finance plugin for Claude Code also recommends this report for verifying onboarding, reviewing the wallet registry and documenting compliance. For balances per wallet, the skill's catalog points to the related Asset Balances report.